**Q: We publish our plugin as a zip file on a web server. Can the Claude Agent SDK for TypeScript install it from there?**

Yes. Version 0.3.224 added a plugin config variant to `Settings` with `source: 'archive'`, made for installing plugins from a zip over HTTPS. It takes a `url` and an optional `sha256`:

```ts
{
  source: 'archive',
  url: 'https://example.com/my-plugin.zip',
  sha256: '<hash>' // optional
}
```

The address above is a placeholder for your own. The variant is for zips served over HTTPS, so make sure your server offers the file that way. You can leave `sha256` out, and you need version 0.3.224 or later for this variant.